**Claude API sent back an error. How do I get the HTTP status and headers out of the Python exception?**

Catch `APIStatusError`. The Anthropic Python SDK raises it when the API returns an error response, meaning a 4xx or 5xx status. Two attributes hold the detail: `status_code` is the status, and `response` is the raw `httpx2.Response`, headers included.

```python
import anthropic

client = anthropic.Anthropic()

try:
    client.messages.create(
        max_tokens=1024,
        messages=[{"role": "user", "content": "Hello, Claude"}],
        model="claude-opus-5-6",
    )
except anthropic.APIStatusError as e:
    print(e.status_code)
    print(e.response)
```

Note the type of `response`: it comes from `httpx2`, the SDK's default HTTP backend. Failures to reach the API raise a different class, `APIConnectionError`.